A theater ticketing agent must hold seats one step at a time, since each hold changes what is available. Its developer noticed that a Claude API response asked for three holds at once, so the code now switches off simultaneous calls in the follow-up request that returns the results. The three calls are still there, and the setting looks broken.

The setting is `disable_parallel_tool_use`, and the likely cause is that it was set too late in the conversation. It must be set on the request that returns `tool_use`, the block in which Claude asks to call a tool. Setting it on a later request has no effect on earlier tool calls, which is why it seems ignored. The ticketing code should include `disable_parallel_tool_use` on the request that carries the customer's seat question, before Claude produces any hold calls.